Over several weeks of experiments, Yuki adjusted how her research lab's Claude spans are exported, and she no longer remembers the starting values. Some days she wants to tweak one setting, and today she wants a clean slate.

The `traces` parameter of the Claude API's beta Update a Telemetry Destination endpoint covers both cases. A telemetry destination is an organization's OpenTelemetry export target, edited with `POST /v1/organizations/telemetry_destinations/{destination_id}`. An object in `traces` changes only the settings it includes, and the omitted ones keep their stored values. This body touches `traces.endpoint_url` alone:

```json
{"traces": {"endpoint_url": null}}
```

For the clean slate, Yuki sends `traces` itself as `null`. That sets every traces setting to its create default, the default that applies when a destination is created:

```json
{"traces": null}
```